Object age drives removal in one cloud, while an earlier delete drives it in the other. A team running Enterprise Frontier Safeguards (EFS), a beta feature, on an Amazon S3 bucket will see each old object version last a minimum of 3 days after a delete before it is permanently removed, because that bucket is versioned. With Google Cloud Storage, each Sealed Safety Data object goes after reaching 28 days of age, under rules that have to stay unmodified. The mechanism in both cases is the customer-owned bucket's lifecycle rules.